Being in beta doesn't keep Claude's status notes between tool calls out of zero data retention. A `/v1/messages` request with `thinking` that shows these notes, known as progress updates, uses a feature that is eligible for it. The eligibility has an exception, since Covered Models are subject to restrictions. Check whether your model is a Covered Model when you send `thinking-display-updates-2026-08-18` and set `display` to `"updates"` on the Messages API.